**Interaction notes: ZDR, CMEK and HIPAA readiness in one organization**

Claude Models on Google Cloud (Anthropic managed) offers zero data retention (ZDR) on request, customer-managed encryption keys (CMEK) backed by Google Cloud KMS, and HIPAA readiness. Two pairings among them have consequences.

**ZDR with HIPAA readiness**

Turning on HIPAA readiness in the Claude Console has three prerequisites: active negotiated pricing with Anthropic, a Console session opened with the `roles/claude.admin` role, and an organization that has no ZDR arrangement. An organization with ZDR fails the third. The way forward is a separate organization, set up in a different Google Cloud project. Negotiated pricing has to be active for that organization as well. Enabling HIPAA readiness is irreversible, since an administrator can't disable it afterward.

**CMEK with the BAA record**

CMEK lets you use your own Google Cloud KMS key. Your Anthropic account representative turns it on for the organization, and you then open the Claude Console and create, add, verify and attach the key.

The pairing matters when you accept Anthropic's Business Associate Agreement (BAA). Ordinarily Anthropic emails a record of the acceptance to the address entered during account setup. If even one workspace has a customer-managed encryption key, that email might not be sent. Download the BAA from the **HIPAA compliance** card after accepting.

**A second recipient for the record**

One additional address can receive a copy, under these conditions:

- You enter it before you accept.
- It's in the same domain as the account setup address.
- The account setup address isn't on a public email provider. If it is, no second address can be added.